**What admins can and cannot do with local Cowork history**

An admin cannot centrally delete or manage the history of a Claude Cowork session that ran on a member's machine, and no deletion endpoint exists yet for such sessions. Retrieval is different: on Claude Enterprise, the Compliance API lets admins pull that content. The limits exist for data that lives on users' computers and sits outside Anthropic's standard data retention policies, an arrangement known as local conversation storage.